Programmatic Tool Calling (PTC) in the Claude API optimizes workflows that have sequential dependencies, meaning that one tool call relies on what an earlier call returned. With PTC, Claude writes code that orchestrates the entire workflow in the code execution environment. That code makes tool calls in a loop and maintains state from one call to the next. Work that would otherwise take many sequential API round trips is turned into fewer calls with smarter orchestration.